An online travel agency wants to freeze its agent infrastructure over the holiday rush. An engineer denies `aws-external-anthropic:Delete*` on a contractor role, then finds that the role can still archive an environment. Adding more verb wildcards still leaves the role able to stop work items.

Two gaps in Claude Platform on AWS IAM matching explain this. A deny on `Delete*` leaves `ArchiveEnvironment` untouched. `ProcessEnvironmentWork`, the action self-hosted sandbox workers use to handle work items, escapes all four of the `Create*`, `Update*`, `Delete*` and `Archive*` wildcards.

Closing every write route under `/v1/environments` takes a deny on five actions:

```text
aws-external-anthropic:CreateEnvironment
aws-external-anthropic:UpdateEnvironment
aws-external-anthropic:ArchiveEnvironment
aws-external-anthropic:DeleteEnvironment
aws-external-anthropic:ProcessEnvironmentWork
```